**Press feedback in a backdrop shader without touching mod state**

*Experienced with shaders, new to Claude Code mods. I want a flash on press and a ripple timed from it. Do I need a round trip through the mod?*

No, the shader can do both. `pointer.down * (1 - pointer.gone)` equals `1` while the press lasts and fades afterward, with no change to your mod's state.

For timing, test every pointer in the loop for `down` at `1` and read its `age`, the seconds since the press. Don't assume it's the first entry: a press arrives as a new pointer, so its position in `pointers` varies.

```typescript
let press = 0
for (const pointer of pointers) {
  press = max(press, pointer.down * (1 - pointer.gone))
}
```

`Shader` backdrops need Claude Code v2.1.326 or later in the Desktop app's Code tab.